`anthropic-version` and `anthropic-beta` are the two optional headers of the Claude API's beta Archive Federation Issuer endpoint, `POST /v1/organizations/federation_issuers/{federation_issuer_id}/archive`, which archives a registered external OIDC identity provider. `anthropic-version` is a string, for example `2026-10-21`. `anthropic-beta` is an array of AnthropicBeta values. Authentication is separate from both and requires an OAuth access token with the `org:admin` scope.